**`OTEL_LOG_RAW_API_BODIES`**

`OTEL_LOG_RAW_API_BODIES` turns on raw request logging for Claude Code. Given a value of the form `file:<dir>`, Claude Code writes each request body to the directory `<dir>`. In a Claude Agent SDK session, these bodies show the system reminders (context Claude Code adds to the conversation) that the SDK message stream omits. In TypeScript you can pass the variable through the `env` option, which replaces the inherited environment, so spread `process.env` into it:

```typescript
import { query } from "@anthropic-ai/claude-agent-sdk";

for await (const message of query({
  prompt: "Review this authentication module",
  options: {
    env: { ...process.env, OTEL_LOG_RAW_API_BODIES: "file:/tmp/claude-requests" }
  }
})) {
  if (message.type === "result") console.log(message.subtype);
}
```